The QuickDesign skill (anthropics/claude-plugins-community) sets a retry policy for banana edits, the image edits made with Nano Banana. Claude uses 1-2 silent regenerations to fix obvious anatomy problems before involving the user. The skill's reasoning is that a retry is cheap, about 12 credits, while the user's attention is not. If the third generation still has issues, Claude surfaces both problem versions so that the user can decide which path to tweak.